Claude for Manufacturing, Anthropic's plugin, ships no scheduler; any mechanism that starts a Claude session on a cadence works. Its scheduling document names three. The first is Claude Code's own scheduling, where the customer runs Claude Code and it is available to them. The second is the operating system (cron, systemd timers, Task Scheduler) invoking Claude headlessly against a prompt like "run the morning production report for yesterday". The third is a person asking for the report.